`resource.verb` is the short form in which the IAM permissions of Claude Models on Google Cloud (Anthropic managed) are written. In `files.list` the resource is `files` and the verb is `list`; in `messageBatches.cancel` they are `messageBatches` and `cancel`. The verbs `get` and `list` mark the read-only permissions. Google Cloud IAM permissions for this product are each checked either on a workspace or on the Anthropic organization.